The strategy page of the Parameter Fixation Strategy skill's deliverable, in Anthropic's bio-research plugin, records answers to four strategic questions: quick prototype (how to test quickly), team strengths (who is good at what), the scientist's passion (what energizes them) and competitive advantage (their edge). It also asks for a historical parallel, an example like Illumina where constraints drove innovation, described by the constraint, the innovation made within it and its application to the scientist's project.